**The name collision error on plugin create hands me a plugin ID. Is that always our team's plugin?**

It may not be. In the Claude Enterprise Plugins API, `409` `plugin_name_taken` from `POST /v1/organizations/plugins` only means the name is in use in that marketplace, and someone else could have made the plugin in `details.plugin_id`. Work through it in order. If a previous attempt of yours might have created the plugin, start by finding out whether that upload was stored. Next, upload a version to `details.plugin_id` only when it is the plugin you intended to update. If it isn't, or if the error has no `details.plugin_id`, edit `name` in the manifest and upload under the new name.